Sage, the Epilepsy Foundation's Claude-powered assistant, began showing behaviors its team had never programmed, according to Chief Technology and Innovations Officer David-Alexandre Jost. When the team investigated, it found the behaviors were baked into the content it had ingested. The Foundation's lifestyle articles give real recommendations, such as how to handle a situation at school or how to make the most of a few minutes with a neurologist, and Jost said Sage learned to offer that kind of guidance on its own. He concluded that the Foundation does not have to prompt everything into the agent, since a lot already sits in the knowledge base.